For the details of one account belonging to a Zoom Partner, Subreseller or End Customer, the Zoom Commerce API offers `GET /commerce/accounts/{accountKey}`, named `getAccountDetails`. To list every account associated with a Zoom Partner/Sub-Reseller by account type, it offers `GET /commerce/accounts`, named `getAllAccounts`. Both appear under Account Management in the Zoom plugin's Commerce reference in the anthropics/knowledge-work-plugins repository.